Dev maintains a small mod, an add-on that hooks into Claude Code, which records a summary each time he shrinks a long conversation with `/compact`. After updating, the mod stops catching that output, with no edits on his side.

Claude Code 2.1.333 changed how that output arrives. What `/compact` prints now reaches `session.append` by door `compaction`, where a door is the label for the way content comes in. This is a breaking change for mods that match `/compact`'s output on door `command`, which is what Dev's mod did. The fix is to update the mod so that it matches door `compaction` for this output. Any other mod author who watches `session.append` for `/compact`'s output on door `command` needs the same edit from 2.1.333 onward.